**`install.sh`: the native Claude Code installer for macOS, Linux and WSL**

The script at `https://claude.ai/install.sh` performs the native install of Claude Code, which is the recommended installation method. It serves macOS, Linux and WSL (Windows Subsystem for Linux). Open a terminal and run this command, which downloads the script with `curl` and pipes it to `bash`:

```bash
curl -fsSL https://claude.ai/install.sh | bash
```

Windows PowerShell and CMD have their own, different install commands.